An in-app "activity this month" chart is the next ticket for a developer at a game-dialogue generation tool, whose studio customers have linked their own Claude organizations. Her server already holds a federation token for status checks and a client assertion for unlinking, and she assumes one of those will also fetch usage.

Claude Platform OAuth linked billing (beta) names a different credential for this job. Reading linked customers' usage from a back end takes an Admin API credential. Each task has its own requirement: the operator service account's Workload Identity Federation token checks status and calls the unlink endpoint, the client assertion (a JWT) unlinks through `auth.claude.com`, and the Admin API credential reads usage. Before writing the chart's data job, she needs to obtain that Admin API credential for her organization.